**Q: I assumed Claude Code mods were local-only. A teammate says she sees a mod's pane in a cloud session. Is that possible?**

Yes. A mod is a plugin with event handlers called hooks, and in a cloud session those hooks run provided the plugin reaches the cloud session. What the mod draws shows in the Claude Desktop app and at claude.ai/code, for sessions you start from either one or with `claude --cloud`.

Two limits apply. `Image`, `Client`, and terminal-only interface elements don't appear in cloud sessions, so a pane built from them will be missing those parts. Also, if an organization uses the unified HIPAA configuration, its cloud sessions don't show what mods draw at all.